**Ctrl+R and session auto-titles in Claude Code 2.1.314**

Ctrl+R, used with Claude Code's prompt history, began matching text inside collapsed `[Pasted text]` pills in version 2.1.314. Session auto-titles improved in that release too. A session that starts with a skill or with a prompt-based command, such as `/security-review`, now gets a title from that skill or command instead of staying untitled.